**Q: Where do I actually start a Claude Data dashboard? And where does it go afterward?**

There are two starting points. You can ask Claude in any chat, with a request like "Build a dashboard of this quarter's revenue by region." Or you can begin from the Artifacts tab:

1. Go to the "Artifacts" tab.
2. Select "Data."
3. Describe what you want to make.

Whichever route you take, everything you create with Claude Data is saved in the **Artifacts** tab, so look there to find it later. Connect your data warehouse or app before you begin, since Claude runs its queries against that connected data.